Starting with v2.1.246, a Claude Code session that changes directory also changes which project settings it reads. Both `.claude/settings.json` (shared with the team) and `.claude/settings.local.json` (personal) come from the destination directory. The personal file still obeys its location rules, which put it at the repository root unless an exception applies, for example when that root is your home directory. The command that moves the session is `/cd`.